The `agent_id` claim in an agent identity token from self-hosted Claude Managed Agents holds the agent's ID in the API. A receiver, an MCP server or gateway, should base access rules on it and accept a request only when a rule allows that ID. The rule is needed because the author of any agent can ask for a token for the receiver's audience. Subagents need rules covering their own IDs.